High performance against the company's own safety benchmarks is the most notable reason Claude "has consistently been the strongest choice" for the student-facing tools of one K-12 platform, where stakes are highest. No model enters that platform without first undergoing extensive red-teaming (deliberate attempts to expose failures). The claim is from Chris Rohlfs of MagicSchool, who made it while explaining the selection of Claude Haiku 4.5 for moderating student messages.